Picture a support channel in Slack with a Bundle attached that holds a key for the billing API. Any person who can work with Claude in that channel can have Claude call billing with the key. The key should therefore have the access Claude needs and nothing beyond it. This applies to every Claude Tag Bundle credential, which Claude Enterprise organizations add through the Claude Tag API while it is in beta.